**Our eval finished and I have a pile of JSON rows. Is that what I send my team, or should I write a quick HTML index over it?**

Neither. In the build-eval workflow of the claude-api skill, which helps you build an eval for a Claude-powered app, the thing people read is the generated `report.html`. The raw results are input to a report builder, and you shouldn't hand-roll your own HTML index. The skill has two builders: `build-report.mjs`, the full viewer, which is usually absent from the extracted skill, and `build-report-lite.mjs`, which is always extracted with it. Run whichever applies with `node` or `bun` against the flow directory, `.claude/hillclimb/<flow>/`, and share the `report.html` it writes.